Preventing a sandboxed command from redirecting or replacing the files that hold its output was the aim of one change in Claude Code 2.1.251. It applies when commands run in the sandbox. To achieve this, the release altered the way Claude Code creates, and then reads back, its Bash command output files.